On the wall of a robotics-kit startup hangs a sticky note listing header strings. The developer who wrote it uses beta parts of the Claude API through `curl`, and each request needs a matching `anthropic-beta` header that he copies from the note, occasionally picking the wrong line.

The Anthropic CLI, `ant`, takes over that lookup. It exposes Claude API resources as shell subcommands, and commands written with the `beta:` prefix automatically set the right `anthropic-beta` header on the request. The prefix appears as part of the command name, as in `ant beta:worker`. When he calls a beta resource through its `beta:`-prefixed subcommand, he neither types the header nor has to remember its value, because the CLI supplies it.